**Renew or leave alone: TLS for a new `auth` hostname**

Adding a route named `auth` for an OAuth authorization server gives a Claude Enterprise MCP tunnel a new hostname, such as `auth.abc123.tunnel.anthropic.com`. If the proxy's server certificate is not a wildcard, renew it with one that includes this hostname too, and only then apply the change to the running stack. No renewal is needed if the proxy uses a wildcard certificate, like the one the setup component provides.